The Change Playbook of the ad-manager skill in Anthropic's small-business plugin warns that restarting a paused ad campaign is not free. A restarted campaign goes back into the ad platform's learning period and performs worse for several days. The playbook tells Claude to say so to the owner, so the dip in performance is part of what the owner hears about a restart.